**What arguments does the update call need if all I want is a newer idle timestamp? Python SDK, self-hosted Claude Managed Agents, dozens of idle sessions.**

Only the session ID. An update with no changes resets idle time when an administrator sends it. List the agent's idle sessions and update each one:

```python
client = Anthropic()

for session in client.beta.sessions.list(
    agent_id="agent_local_011CYm1BLqPXpQRk5khsSXrs", statuses=["idle"]
):
    print(session.id, client.beta.sessions.update(session.id).updated_at)
```

Replace the agent ID with yours, and run the script from a terminal that points at your server. Each line of output shows a session ID and the `updated_at` value from the update result. If the agent is paused, run this once its status is `paused` and just before you unpause it.